From a user's seat in Notion, Claude appears to act as a teammate or another agent would: it comments, updates things, and writes Notion pages and files. The plumbing behind that activity stays out of view. As product manager Eric Liu explained to Anthropic, the session is streamed into Notion's client from Claude Managed Agents, the Anthropic APIs on which Notion built its External Agents feature.